**Anatomy of a `text_delta` event**

A delta of type `text_delta` delivers a fragment of Claude's text when the Claude Messages API streams a response. It is nested inside a `content_block_delta` event, under the `delta` key, and the fragment itself is in `text`:

```json
{
  "type": "content_block_delta",
  "index": 0,
  "delta": { "type": "text_delta", "text": "Hello frien" }
}
```

As `"Hello frien"` shows, a fragment can stop in the middle of a word.